**Q: What does the Link profile button actually link, and can it wait until I've filled in the application?**

In Anthropic's Verification Portal, **Link profile** ties your company's Claude organization to your user profile at the vendor whose link you opened. The portal refers to that vendor as a platform or partner.

Click it before applying. The sequence runs like this: open the vendor's link and sign in to your organization, click **Link profile**, open **Enterprise Frontier Safeguards** (a beta program) from the programs offered, and start the application. Should the form ask how you're applying, choose **From a platform's link**.

If Anthropic has already approved your company, you still link the organization, but you skip the application and go on to finish setup.